Amazon Bedrock and Microsoft Foundry users stayed on a beta version on January 29, 2026, while Claude API users received a release that needed no beta header, supported more schemas, and improved grammar compilation latency. The models covered on the Claude API were Claude Opus 4.5, Claude Sonnet 4.5, and Claude Haiku 4.5, with Haiku 4.5 supported since December 4, 2025. The feature, used for schema-conformant responses, is structured outputs.